A network administrator at a furniture manufacturer asks for a written specification before creating an HTTPS entry point for the team's code-migration agent, which works with Git repositories.

A TLS load balancer or ingress in front of a self-hosted Claude Managed Agents server (the `cma-server` Service, plain HTTP on port 8400) needs these settings:

- **Paths and headers:** pass them through unchanged.
- **Body size:** accept requests up to 32 MiB, with higher upload limits if the Files API is used.
- **Responses:** pass them through unbuffered and never cache them.
- **Retries:** never resend a `POST` that a server already accepted.
- **Default read timeout:** 2 minutes.
- **Git read timeout:** 10 minutes for paths matching `^/cma-[a-z]+/git/`.

The timeouts therefore need two rules, and this agent's Git requests make the longer one relevant. Traffic must also go only to servers that are ready, which the `cma-server` Service already handles.